SEP-2577 is the reference attached to the deprecation of roots in the Model Context Protocol (MCP), which took effect as of protocol version 2026-07-28. Roots let a server ask a client for directories or files to operate on, and the feature stays in the specification for at least twelve months. The deprecated roots types are `ListRootsRequest`, `ListRootsResult` and `Root`.